**`sandboxes` verbs for cma-dispatcher on the claim path**

The `sandboxes` resource lives in the `agents.x-k8s.io` API group of Kubernetes Agent Sandbox. When Anthropic's `cma-dispatcher`, the process that gives each CMA session its own sandbox pod, runs with `-claim-mode sandbox_claim`, its namespaced Role needs four verbs on `sandboxes`: get, list, watch and patch. Create and delete are absent from this list. The dispatcher needs those two on `sandboxes` only on the direct path (`-claim-mode direct`), where it creates the Sandbox itself.